**Longer retention for research or statistical purposes**

Research or statistical work is one reason that information derived from a Claude Free, Pro or Max user's personal data may stay with Anthropic for a longer time. The longer retention concerns data that Anthropic has anonymized or de-identified for those purposes. This term belongs to Anthropic's consumer products; commercial products such as Claude for Work and the Anthropic API are addressed in a separate retention article.